Before designing long-running work for Claude Models on Google Cloud (Google managed), rule out two approaches. One is pausing or continuing turns inside a batch: requests in a Google Cloud batch prediction job neither receive nor submit the token that resumes a turn. The other is relying on message threads, which are missing from the platform regardless of whether resumption is enabled. Both limits are platform-specific rules listed for Resumable Messages, the beta feature behind the `resumption-2026-10-08` header, when it runs on the Google managed offering.